Three pieces of post-call work can come out of a transcript or a seller's own notes: an email following up on the meeting, a Slack summary for the deal channel, and proposed changes to the opportunity, like its stage, close date, and next steps. The opportunity changes are drafts that the seller reviews. Claude produces these after each call through Anthropic's Salesforce in Claude plugin.